A student writing his first multi-turn agent converts each Claude response into plain dictionaries before adding it to the history. He is unsure which parts to carry forward and has so far kept only the visible text.

The agent loop in the Claude Cookbook context engineering notebook, written with the Anthropic Python SDK, preserves four block types when it rebuilds the assistant message for the next request:

```python
if block.type == "text":
    serialized.append({"type": "text", "text": block.text})
elif block.type == "tool_use":
    serialized.append({"type": "tool_use", "id": block.id,
                       "name": block.name, "input": block.input})
elif block.type == "thinking":
    serialized.append({"type": "thinking", "thinking": block.thinking,
                       "signature": block.signature})
elif block.type == "compaction":
    serialized.append({"type": "compaction", "content": block.content})
```

A `tool_use` block, a tool call, keeps `id`, `name` and `input`. A `thinking` block keeps both `thinking` and `signature`. A `compaction` block keeps `content`, the summary that replaces prior turns. The list becomes the content of one assistant message.